Taking a service account out of a workspace is a DELETE on /v1/organizations/workspaces/{workspace_id}/service_accounts/{service_account_id}, answered with `*anthropic.BetaOrganizationWorkspaceServiceAccountRemoveResponse`. A GET on that path reads the entry and a POST changes it, each producing `*anthropic.BetaServiceAccountWorkspaceMember`. The Anthropic Go SDK maps these to the beta methods `Remove`, `Get` and `Update` of `client.Beta.Organization.Workspaces.ServiceAccounts`. The string after the context must be the service account ID. The workspace ID does not go in that position.

```go
// getParams:    anthropic.BetaOrganizationWorkspaceServiceAccountGetParams
// removeParams: anthropic.BetaOrganizationWorkspaceServiceAccountRemoveParams
sa, err := client.Beta.Organization.Workspaces.ServiceAccounts.Get(ctx, serviceAccountID, getParams)
removed, err := client.Beta.Organization.Workspaces.ServiceAccounts.Remove(ctx, serviceAccountID, removeParams)
```